**Exact list, please: which variables cross from the spawn script into the sandbox?**

Five of them, for a self-hosted Claude Managed Agents sandbox (beta) launched through `ant beta:worker poll --on-work`:

```bash
exec docker run --rm \
  -e ANTHROPIC_SESSION_ID -e ANTHROPIC_WORK_ID \
  -e ANTHROPIC_ENVIRONMENT_ID -e ANTHROPIC_BASE_URL \
  -e ANTHROPIC_WORK_SECRET \
  -v "/host/outputs/$ANTHROPIC_SESSION_ID":/workspace \
  your-image
```

The script's own environment also holds `ANTHROPIC_ENVIRONMENT_KEY`, set by the poller. That key stays on the host. The worker in the sandbox doesn't need it, since it authenticates with the work item's secret, carried in `ANTHROPIC_WORK_SECRET`. The same five names apply if another launcher replaces `docker run`. Never hand over the script's whole environment: that would include the environment key, which gives access to every session in the environment, and the agent's commands can read the worker's variables.